**Last I checked, Opus 4.8 was the newest Opus. What Opus and Fable versions can I pick on Claude Models on Google Cloud (Anthropic managed)?**

The lineup goes past 4.8, up to Claude Opus 5.6. These are the current Opus models and the Fable models, with IDs identical to the Claude API's:

| Model | Model ID |
| --- | --- |
| Claude Opus 5.6 | `claude-opus-5-6` |
| Claude Opus 5.5 | `claude-opus-5-5` |
| Claude Opus 5 | `claude-opus-5` |
| Claude Opus 4.8 | `claude-opus-4-8` |
| Claude Opus 4.7 | `claude-opus-4-7` |
| Claude Opus 4.6 | `claude-opus-4-6` |
| Claude Fable 5.2 | `claude-fable-5-2` |
| Claude Fable 5.1 | `claude-fable-5-1` |
| Claude Fable 5 | `claude-fable-5` |

Claude Opus 4.5 (`claude-opus-4-5-20251101`) is also offered but is deprecated. If you have a zero data retention arrangement, verify that it applies to Claude Opus 5.6 before calling that model.